# Negotiating the lifetime of an MCP webhook subscription

SEP-3415, the Model Context Protocol (MCP) Events Extension proposal, was created on 2026-10-05 and has Final status. It records the design as accepted, and the current MCP specification governs later changes. In its webhook delivery mode, a client registers a callback URL with `events/subscribe` and the server POSTs events to it. Each such subscription has a time to live (TTL) that the two sides settle at subscribe time. The client proposes a lifetime in the request field `ttlMs`. The server answers with `refreshBefore`, and that answer is the authoritative grant.

`ttlMs` is an optional, nullable integer counted in milliseconds, and it takes three forms:

| Request | Meaning |
| - | - |
| `ttlMs` omitted | Use the server default |
| An integer, such as `3600000` | Suggest that lifetime (here, one hour) |
| `ttlMs: null` | Request no expiry |

The client makes the suggestion because it knows best how long it will be around. A short-lived session should suggest minutes. A long-lived tenant with many subscriptions can suggest days or more.

The grant SHOULD be less than or equal to the suggestion, since a longer one risks deliveries to an endpoint after the client's expected lifetime has ended. One exception is sanctioned: a server MAY raise an impractically short suggestion to its minimum TTL so that refresh storms cannot overwhelm it.

A response of `refreshBefore: null` grants no expiry. Such a subscription lasts until the client calls `events/unsubscribe` or the server terminates it. No expiry exceeds every finite suggestion, so a server MUST NOT return `null` unless the request carried `ttlMs: null`. A server that receives `ttlMs: null` and does not want the commitment returns a finite `refreshBefore`, which the client handles like any other grant.